**Where do errors surface once the Go runner is going?**

*With the Claude Go SDK's tool runner, do I check an error when I create it, or somewhere later?*

Later, inside the loop. `client.Beta.Messages.NewToolRunner` is assigned to a single variable, and `runner.All(ctx)` yields a message and an error together, so test `err` on every iteration. When creating this beta runner, pass the `[]anthropic.BetaTool` slice first. The model, token limit and messages go second, nested under `BetaMessageNewParams` in `anthropic.BetaToolRunnerParams`. The tools below come from `toolrunner.NewBetaToolFromJSONSchema`.

```go
runner := client.Beta.Messages.NewToolRunner(
	[]anthropic.BetaTool{getWeather, calculateSum},
	anthropic.BetaToolRunnerParams{
		BetaMessageNewParams: anthropic.BetaMessageNewParams{
			Model:     anthropic.ModelClaudeOpus5_6,
			MaxTokens: 1024,
			Messages: []anthropic.BetaMessageParam{
				anthropic.NewBetaUserMessage(anthropic.NewBetaTextBlock("What's 15 + 27?")),
			},
		},
	},
)

for message, err := range runner.All(ctx) {
	if err != nil {
		log.Fatal(err)
	}
	fmt.Println(message)
}
```